Claude Platform on AWS is a way to reach the Claude Developer Platform through AWS infrastructure, and Anthropic is the company that operates it. Three AWS mechanisms are involved. Requests are authenticated with SigV4, the AWS request-signing scheme. Permission to use the service is governed by AWS IAM access control. Charges are billed through AWS Marketplace.